**`action_urls` vs `enrollment_url`: which one?**

*Two endpoints seem to produce Verification Portal links. Are they interchangeable?*

Your platform decides which one you call. Both create an enrollment link, the URL an end customer opens to link a user profile to their Anthropic organization.

The standard call is `POST /v1/user_profiles/{id}/action_urls`, with `action.type` set to `enroll_end_user` in the body:

```json
{"action": {"type": "enroll_end_user"}}
```

On Claude Platform on AWS, call `POST /v1/user_profiles/{id}/enrollment_url` instead. It takes no body and needs this beta header:

```
anthropic-beta: user-profiles-2026-08-18
```

Either response carries `url`, the link itself, and `expires_at`, the time it stops working, so code that reads those two fields can be shared between the two paths.